`event.asSessionStatusIdle().stopReason().isRequiresAction()` is the Anthropic Java SDK (beta) expression that separates two kinds of idle Claude Managed Agents session. A result of true means the stop reason is `requires_action`: the session is waiting on the client, so the loop keeps streaming. A result of false means the loop can `break`. The expression belongs behind an `isSessionStatusIdle()` check.

```java
if (event.isSessionStatusIdle()) {
    boolean waitingOnClient = event.asSessionStatusIdle().stopReason().isRequiresAction();
    if (!waitingOnClient) break;
}
```